**A typo or a blocked route to the mail server in self-hosted Managed Agents**

A misspelled mail host, a wrong port number, and a network with no direct route to the mail server all belong on the same checklist for a self-hosted Claude Managed Agents server. Work through it when a log message includes `connection refused`, `lookup`, or `i/o timeout`. Reread the values of `mail.host` and `mail.port`, then confirm that the server itself can reach them directly. Follow the repair with a server restart.